**Empty Search results and macOS API key errors in Claude Code**

API key errors on macOS with a locked keychain began producing a hint in Claude Code 2.0.30, which points the user to the command `security unlock-keychain`. A second problem was addressed in that version: Search coming back with no results while config discovery failed. The fix was to remove support for custom ripgrep configuration.